**Worth a second check in any channel-sync job**

A sync job compares an approved list of Slack channels with those set up for Claude and drops whatever isn't listed. If a typo leaves an active channel off that list, the cost is permanent: the channel's sessions and its memory are deleted, and the step can't be reversed. That step is removing a channel from Claude Tag, a risk to plan for when using the Claude Tag API (beta, Claude Enterprise organizations only).